**Setup file (Amazon S3) and Terraform file (Cloud Storage)**

The setup file for Amazon S3 and the Terraform file for Google Cloud Storage are what your customer runs to set up their own Enterprise Frontier Safeguards (EFS) bucket. Each comes with commands. Even when you register the bucket with the Claude Platform Admin API, you get the file and its commands from the Claude Console, after the registration call. If you want to review the S3 file first, read the Amazon S3 setup files.